**Handling `agent.custom_tool_use` on allow and ask**

`agent.custom_tool_use` is the event that delivers a custom tool call to the API client in Claude Managed Agents (beta, header `managed-agents-2026-04-01`), and its `evaluated_permission` holds the server's decision. On allow, the client runs the tool and sends `user.custom_tool_result`. On ask, there is one step first: the client answers with `user.tool_confirmation` naming the event id. Only if that answer allowed the call does the client run the tool and send `user.custom_tool_result` for the same id.